To stay current, a script at a shipping broker downloads the whole history of Claude organization events every hour and throws away the rows it has seen. Its author wants to fetch only what is new and know when to stop.

The Activity Feed of the Compliance API supports that with a cursor, a saved activity ID marking the reader's position. Activities come back newest first, and ties in `created_at` are broken by activity ID. Catching up works like this:

1. Request a page with `before_id` set to the saved cursor.
2. Keep walking pages forward by `before_id` while `has_more` is `true`.
3. When `has_more` is `false`, the script has reached the present, and that final response's `first_id` becomes the new cursor.

A complete integration also needs an initial backfill and has to respect the safety conditions on cursor persistence, both part of Anthropic's cursor-driven incremental read loop.